**Q: Entra extension attributes are private to each user, right? I planned to store everyone's Claude for M365 gateway token there.**

They aren't private. Extension attributes are directory data, not a secret store, and Microsoft warns against keeping account credentials in them. By default, member users of an Entra tenant can read all directory information, with a few exceptions. A credential stored on one user is therefore likely readable by colleagues and by any application permitted to read the full profile. Whoever reads a `gateway_token` can use your LLM gateway as that user.

Use attributes for non-secret values: URLs, regions, project IDs, and role ARNs. The same applies with your own Entra app registration, so leave out `azure_api_key` or an `otlp_headers` value with a token. Deliver credentials through a bootstrap endpoint instead.